*Halo Elecs., Inc. v. Pulse Elecs., Inc.*, 579 U.S. 93 (2016) is the authority that the `/claim-chart` skill in Anthropic's claude-for-legal repository cites for willful patent infringement. Beside the citation, the skill notes that treble damages come under §284. Willfulness appears in Step 5 of the skill's patent workflow, which applies to infringement charts only and tells Claude to flag the issue without giving an opinion on it.